**Q: We're thinking of asking the privacy-legal policy-monitor skill about a planned feature. Do we get a straight answer or an essay?**

A straight answer comes first. For a direct query about a proposed practice, the policy-monitor skill (privacy-legal plugin, anthropics/claude-for-legal) produces an output titled "Privacy Policy Check", followed by the practice in one line. It leads with a bottom line: POLICY UPDATE REQUIRED, ADVISABLE or NO UPDATE NEEDED. Four sections follow. "What's covered" briefly lists aspects that the current policy already addresses. "What's missing" gives each gap, why it matters for legal, reputational or consistency reasons, and suggested language. "What conflicts" sets out any conflicts with the policy, and "Timing" says when the update should happen.